**Q: Jira Cloud REST API: quickest way to confirm my credentials work, and how do I look people up?**

Call `GET /rest/api/3/myself`. It returns the authenticated user, and the endpoint reference in the `jira-api` skill of Anthropic's anthropics/claude-tag-plugins repository calls it a good sanity check.

Three endpoints cover looking up other people. `GET /rest/api/3/user` fetches one user and takes `accountId`, the identifier Jira Cloud uses for users. `GET /rest/api/3/user/search` takes `query`, which matches name or email, along with `maxResults`. `GET /rest/api/3/users/search` lists all users and is paged with `startAt` and `maxResults`. The last two paths differ by one letter: singular `user/search` runs a query, while plural `users/search` lists everyone.